# How to start, use and stop the Ruby MCP client

The Ruby client from the Model Context Protocol (MCP) "Build an MCP client" tutorial (docs version 2026-07-28) is a terminal chatbot that lets Claude call the tools of an MCP server. It needs Ruby 3.2.0 or higher and an Anthropic API key.

**1. Start it with the path of a server script.** The command has the same form whichever language the server is written in:

```bash
bundle exec ruby client.rb path/to/server.rb # ruby server
bundle exec ruby client.rb path/to/server.py # python server
bundle exec ruby client.rb path/to/build/index.js # node server
```

**2. Check the tool list.** The client reads the file extension with `File.extname` to tell Ruby, Python and Node.js servers apart, and any other extension raises an `ArgumentError`. It then opens a stdio transport through `MCP::Client::Stdio`, initializes the MCP client and prints the names of the available tools.

**3. Ask questions.** The `chat_loop` method shows a `Query: ` prompt and reads one line with `$stdin.gets`. A blank line is ignored and the prompt returns. If a query fails, the loop prints the error message and keeps running, so the next question can be typed right away.

**4. Leave the session.** Type `quit` in any letter case, or end the input stream.

No manual shutdown step is needed afterwards. The main program calls `client.cleanup` from the `ensure` clause of its `begin`...`rescue`...`ensure` block, and that method closes the transport:

```ruby
def cleanup
  @transport&.close
end
```

An error that reaches the top level, outside the per-query handling, is printed by the outer `rescue`, and the process exits with status 1.